`Anthropic profile login expired` and `Login expired` are the two openings of Claude Code's message for an expired Anthropic credential profile, and each reveals how the profile was found. The first means you selected the profile with `ANTHROPIC_PROFILE`. The second means Claude Code discovered the profile in your configuration directory and its auth mode is `user_oauth`. For `Login expired`, run `/login`: a working `/login` takes precedence over the discovered profile, and Claude Code then authenticates with your claude.ai account.